An existing Claude subscription is what powers the app building in one Claude marketplace plugin, so there are no AI credits to purchase from the plugin's maker. That claim comes from the listing for Floot, which reads: "Claude does the building with your existing Claude subscription, so you don't buy any AI credits from Floot." The plugin builds and hosts websites and mobile apps.